**Stream endpoints in Claude Managed Agents (beta): `/events/stream` and `/stream`**

The session-level stream and the session thread stream are separate endpoints whose paths end in different ways:

```text
GET /v1/sessions/{session_id}/events/stream
GET /v1/sessions/{session_id}/threads/{thread_id}/stream
```

The first carries the session's event stream. The second carries the events of one thread in a multiagent session. The `events` segment appears only in the session-level path, so `/threads/{thread_id}/events/stream` is not a route. Thread endpoints are also beta-gated: they do not exist for a request that carries no managed-agents beta header, whose value is `managed-agents-2026-04-01`.